Matching keys get overwritten, so a map entry named `x` wins over the struct field serialized as `x`. That rule lets a Go program send the Claude API a body field that does not conform to the struct, such as `0.01` where an int is specified. For security reasons, the map should contain trusted data only. The Anthropic Go SDK exposes this through the `SetExtraFields` method on request structs.

```go
p.SetExtraFields(map[string]any{"x": 0.01}) // p is a request struct
```